**Q: Deliveries are signed, so can my MCP webhook callback be plain `http://`?**

No. SEP-3415, the MCP Events Extension (created 2026-10-05, Final), makes `https` a MUST for webhook callbacks. The URL that a client registers through `events/subscribe` as `delivery.url` has to use it.

A signature lets a receiver check a delivery, but it doesn't hide the contents. The proposal's stated reason for the rule is that two things would otherwise transit in cleartext: the event payloads, and the `delivery.secret` in the subscribe request, which is the client-supplied secret behind the HMAC signatures. It also argues that no legitimate remote-server deployment lacks TLS in 2026.